**Keeping a Windows retention period after deploying managed settings**

On Windows, Claude Code stops honoring anything under `HKCU` as soon as the computer has managed settings. An organization that put a retention period there would see it ignored after deploying the managed settings file that makes the organization sign-in mandatory. To keep the period in effect, the administrator writes it into that same file under the key `cleanupPeriodDays`.